Diego's recipe-search function takes a query and a result count. Most people never say how many recipes they want, and he would like five whenever the number is missing.

For a custom tool in the Claude Agent SDK, an optional parameter takes two steps: declare it optional in the input schema, and apply the default value in the handler, the async function that runs when Claude calls the tool. In TypeScript he adds `.optional()` to the Zod field:

```typescript
const searchRecipes = tool(
  "search_recipes",
  "Search recipes by keyword",
  { query: z.string(), limit: z.number().optional() },
  async (args) => {
    const limit = args.limit ?? 5;
    return { content: [{ type: "text", text: `Top ${limit} for ${args.query}` }] };
  }
);
```

Python differs, because the simple dict schema requires every key. There he would use the JSON Schema form, leave the parameter out of `required`, and read it with `args.get()`.